A Claude Enterprise member set to "Custom" who can't start fixes in Claude Security, and can't use Claude Code remote control either, may be missing a single capability. Both of those stop working when the ability to run Claude Code sessions in the cloud is turned off. In a custom role, that ability is the Claude Code cloud sessions capability.